**Putting a wiki server behind a Compose tunnel stack**

Imagine that the only server to expose through a Claude Enterprise MCP tunnel is an internal wiki MCP server. One is enough, because the stack's minimum is a single route. Remove the sample `docs` and `search` entries and write the server in both files.

```yaml
# config/mcp-proxy.yaml
routes:
  wiki: http://10.0.12.7:9000
```

```yaml
# config/tunnel-client.yaml
servers:
  - name: wiki
```

Any further install of this tunnel repeats the same set. The proxy's key, which holds name and URL, is `routes`, and the client's key, which holds the name, is `servers`.